**The SSH user in Claude Desktop on 3P remote sessions**

The SSH user is the account that a remote session runs under in Claude Desktop on third-party (3P). In an SSH remote session, the interface stays on the user's device while the Claude Code engine works on another machine. On a Linux or macOS host, both the engine and the remote server that starts it run as the SSH user. Administrators should review the rights that this account has on the host, `sudo` rules included. The feature requires Claude Desktop 1.40609.0 or later.